Following deliveries from email takes two steps in the design spec for the anthropics/claude-agent-sdk-demos email agent (UI State and Components Specification). Shipping emails are detected and added by `shipping-notification-listener.ts`, and carrier emails then drive status changes through `delivery-update-listener.ts`. The tracked packages appear as a timeline of the journey, a map of locations, or a list with filters. Actions mark a package as delivered, report one as missing or damaged, or add a tracking number by hand. This TypeScript example is the Package Tracker, stored under the state ID `package_tracker`.